An old minimal server in the back office of a bicycle repair chain is the candidate for running an agent's parts-ordering scripts. The developer wants a checklist before touching it.

For a Claude Managed Agents self-hosted sandbox (beta) using the Claude API and the `ant` worker, the process that claims sessions and runs tool calls on the host, four things are required:

1. An existing agent, with its ID noted.
2. A Linux or macOS worker host that has `/bin/bash` at exactly that path.
3. A Claude API key, used from the developer's own machine to create sessions and read queue stats. It stays off the server, where agent tool calls could read it.
4. The `ant` CLI or an SDK on the developer's own machine.

On the network side, the worker needs only outbound HTTPS.